**Q: I'm reading through the math-proof plugin for Claude Code. Near the end of a /math-proof:siege run there's a step where the judge "selects routes." What happens there?**

That step is driven by the SELECT BRIEF, and it is the commit step of the protocol. The judge, the sub-agent directing the attempt, reads the problem, its running notes, the draft proof in `DIR/proof.md` (DIR being the run directory), the final round's results and the claims ledger. It then looks for results that offer a concrete route toward the goal, meaning a named lemma chain or a specific construction. Each such route gets a commit query at the full thinking budget, in this form:

```
Route: [the route]. Write the full rigorous proof.
```

Those queries make up the commit wave.